Anthropic's company newsletter guide, a file in the internal-comms skill of the anthropics/skills repository, suggests that Claude link new documents published in the last week or two if they got a lot of attention. Its examples are company-wide vision docs, plans for the upcoming quarter or half, and things authored by critical executives.